Charging Claude costs back by project is possible in a Claude Enterprise organization, where cost and token usage can be split by claude.ai project and project tag. A reporting tool built for this doesn't need a separate integration for Claude Console organizations, since identical endpoints, parameters, and response fields apply to both. The shared interface is the Usage and Cost Analytics API, currently in beta.